Fast mode in Managed Agents (beta) is requested with `speed: "fast"` in the `model` config object, and two models support it. Claude Opus 5.5 accepts it on the Claude API and on Claude Models on Google Cloud (Anthropic managed). Claude Opus 5 accepts it on the Claude API only. Opus 4.7 and Opus 4.8 have had fast mode removed, and the setting returns an error on either. This list applies to Managed Agents, not to Messages API requests.

```python
model={"id": "claude-opus-5-5", "speed": "fast"}
```